**How to move an MCP extension through its lifecycle**

These steps follow the process that SEP-3392 (created 2026-09-25) set for Model Context Protocol (MCP) extensions. A SEP is a formal MCP proposal, and its track matters at each gate. An Extension Maintainer is a maintainer listed in the extension repository's `MAINTAINERS.md`.

1. **Start as Experimental.** There are two ways in, and neither calls for a SEP. An Extension Maintainer can add the extension to an `ext-<area>` repository, or any Maintainer can create an `experimental-ext-` repository for it.

2. **Enter Beta with an Extensions Track SEP.** The specification then lives at `specification/beta/<name>`. Real usage is welcome at this point. You can still make any change with Extension Maintainer approval only, but breaking changes are expected to be rare and are documented. Do not plan around this step: an extension MUST NOT skip Beta unless the Core Maintainers waive the requirement by a recorded vote.

3. **To remain an extension, enter Stable.** This takes a second Extensions Track SEP and places the specification at `specification/stable/<name>`. An Extension Maintainer still approves protocol changes, but they happen only when a new core protocol revision is released, so implementers get fixed behavior within each revision.

4. **To join the core specification, submit a Standards Track SEP.** Promotion is possible from Beta or from Stable, so reaching Stable first is optional. After promotion, the extension's location is `specification/archived/<name>`. The core specification's rules apply to changes from then on, and the Core Maintainers approve them.